**My laptop has no GPU and we don't have a cluster. Can I get cloud GPUs for Claude Science somehow, and who pays for them?**

Use the Modal plugin. Anthropic's cloud, where Claude Science runs code by default, doesn't provide GPUs, but the Claude Directory offers a plugin for Modal that is meant for cloud GPUs. You can find it at claude.ai/directory/modal.

Usage is billed to your Modal workspace, so that is where the charges for GPU work go.

Your plan determines who takes the first step. On Team and Enterprise plans, an Owner has to add the Modal plugin first. If you are a member on one of those plans, ask an Owner to add it before you plan GPU work around it.